Anthropic handles screenshot images and action requests in real time during each API call of a desktop session, under the API and data retention policy. Capturing and storing the session's data is the developer's side of the arrangement: keyboard inputs, mouse actions, screenshots, and files are kept in the developer's environment rather than by Anthropic. Because the application decides where and how that storage happens, Claude's client-side computer use tool is ZDR (zero data retention) eligible, subject to restrictions on Covered Models.